`ArgumentNullException`/`ArgumentException`, `NotSupportedException` and `OperationCanceledException`/`TaskCanceledException` can all come out of the Anthropic C# SDK, and all are deliberately outside its `AnthropicException` family. The first pair reports argument errors at public entry points. `NotSupportedException` is thrown for operations a platform client can't offer. The last pair is how cancellation and client-side timeouts surface. A clause that catches only `AnthropicException` therefore doesn't catch them.